**Handoff note to a new cost analyst: what must be in place before a tag report runs**

Our agency bills AI spend back to each client, and much of that client work never touches a claude.ai project. People open a standalone chat or run a Claude Code or Cowork session. Chat and session tags exist for this situation: they label work outside projects, so an organization that charges costs to departments or clients can include it. If we only cared about tags on projects, a report by project tag would be the right tool.

The reports come from the Usage and Cost Analytics API, which can break down Claude Enterprise usage and cost by a tag such as a cost code, covering projects, chats, and sessions in one report. The feature is in beta, it is limited to eligible Claude Enterprise organizations, and the beta header is `analytics-usage-cost-2026-08-24`.

Please confirm two groups of prerequisites before you send a request.

The first group is shared with reports by project tag: access, a tag key (the tag's name, such as `cost_code`), and an Analytics API key. You do not have to tag any projects first, because tagged projects are optional.

The second is a tag that members are able to put on chats and sessions. You may need help here, since an owner makes the change. On the tags page at https://claude.ai/admin-settings/tags, the owner finds the tag's **Chats and sessions** setting and chooses **Optional** or **Required**. After that, members can tag a chat or session that isn't in a project.